**Separating trust levels**

To run work at two levels of trust, use two sessions and two profiles instead of splitting the work among sub-agents of one session. The reason is that the sandbox, the token and the policy all belong to the session, and every sub-agent in it uses the same three. This guidance comes from openshell-policy, the claude-quickstarts reference that runs Claude Managed Agents tools in NVIDIA OpenShell sandboxes under a signed network ceiling.